The lead engineer of a wine-pairing app has one objection to automating its tool calls. He assumes that the Claude SDK would run from question to answer in a sealed box, leaving no place to catch a failed cellar lookup or rerun a bad turn.

The Claude SDK tool runner (beta; Python, TypeScript, Java, Go, Ruby, PHP and C#) is open at every step. Each iteration yields the assistant message before the requested tools run, and application code can intervene there. Three common needs are covered without a hand-written loop:

- Error interception: inspect a tool result before it returns to Claude.
- Result modification: change the result, for example by adding `cache_control`.
- Per-turn retries and parameter changes: raise `max_tokens` and re-run a truncated turn.

Human-in-the-loop approval, custom logging, conditional execution and async tools still call for the manual agentic loop.